**Q: Once an MCP extension has its own maintainers, can anyone above them still pull the plug?**

Yes. SEP-3392 (Extension Lifecycle, created 2026-09-25) lets Extension Maintainers, the people listed in an extension repository's `MAINTAINERS.md`, approve many changes on their own, but it leaves the Model Context Protocol Core Maintainers' authority intact. They keep the power that SEP-2133, the earlier SEP that defined the extension lifecycle, gave them over every extension, and that includes modifying, deprecating, archiving or removing it. There is one more layer: Lead Maintainers retain a veto over each Core Maintainer decision that SEP-3392 describes, in line with MCP's governance roles.